**Custom content document or plain text document?**

The custom content document type in the Claude API citations feature is the right choice for material that doesn't work well with sentence chunking. Sentence chunking is what the API does automatically to plain text documents: it splits the raw text into sentences, and Claude cites one sentence or several together, never less than a sentence. A custom content document avoids that automatic split because the developer defines the chunks, at any size, and so sets the minimum citation unit.